A developer maintains a command-line refactoring helper written in Python. It sends a module to Claude Opus 5.5 and prints the rewritten code, and colleagues say the long rewrites take too much time to finish.

Fast mode on the Claude API fits: it runs the same model at up to 2.5x higher output tokens per second, at premium pricing. In the Python SDK, `speed="fast"` is a top-level argument of `client.messages.create`, next to `model` and `max_tokens`.

```python
client = anthropic.Anthropic()

response = client.messages.create(
    model="claude-opus-5-5",
    max_tokens=4096,
    speed="fast",
    messages=[
        {"role": "user", "content": "Refactor this module to use dependency injection"}
    ],
)

for block in response.content:
    if block.type == "text":
        print(block.text)
```

The reply arrives as a list of content blocks in `response.content`. The loop keeps the blocks whose `type` is `"text"` and prints their `text`.